**Where the gateway address goes when a profile is active**

A proxy or gateway address stored in `ANTHROPIC_BASE_URL` is not used by an `ant` command that selects a named profile, unless a key or token is piped to that command. `Authorization` and `X-Api-Key` lines placed in the custom header variable `ANTHROPIC_CUSTOM_HEADERS` are skipped under the same condition. Two places remain for the address of Claude API traffic: the profile's `base_url`, or a flag on the command:

```bash
ant models list --profile "$PROFILE_NAME" --base-url "$GATEWAY_URL"
```

The flag that causes the skipping is `--profile`, and the one that names the gateway is `--base-url`.